A market analyst compared two setups in Managed Agents (beta): one frontier agent working alone, and an orchestrator delegating web reading to cheap workers. The lone agent came in cheaper, but its prompt had never asked it to cross-check anything, so the two bills covered different work.

The Claude Cookbook orchestrator-pattern notebook fixes this by writing the verification standard into the solo agent's `system` prompt:

```python
system=(
    "You research hard web questions with audit-grade rigor. Use "
    "web_search and web_fetch. For EVERY fact you report, verify it "
    "from at least two independent fetches (the authoritative page "
    "plus one corroborating source), and re-fetch when two sources "
    "disagree. Never carry a fact forward on one source or from "
    "memory. In your answer, give each fact with both source URLs, "
    "and explicitly flag any fact where sources conflicted. Before "
    "finishing, audit your own answer: list each claim and check it "
    "has two cited sources."
)
```

With this prompt, every fact needs two fetches, two URLs and a closing self-audit. The analyst should compare costs only with that standard held fixed on both sides.